A bundled connector in a Claude plugin is an MCP connector packaged with the plugin that gives Claude access to an external tool or data source. The service at the other end is run by its provider. That provider may require you to have its own account, or to be on one of its paid plans.